**The `claude_code.*` metrics**

The `claude_code.*` metrics are eight OpenTelemetry time series that Claude Code exports, each carrying the standard attributes such as `session.id`. Count metrics have no unit string.

| Metric | Unit |
| - | - |
| `claude_code.session.count` | none |
| `claude_code.lines_of_code.count` | none |
| `claude_code.pull_request.count` | none |
| `claude_code.commit.count` | none |
| `claude_code.code_edit_tool.decision` | none |
| `claude_code.cost.usage` | USD |
| `claude_code.token.usage` | tokens |
| `claude_code.active_time.total` | s |

When `prometheus` is the only metrics exporter, the three unit strings are omitted.